# How to prepare a platform client for review in the Anthropic C# SDK

In anthropics/anthropic-sdk-csharp, a platform client is a class deriving from `AnthropicClient`. The repository's `REVIEW.md` lists what reviewers look for in one.

1. **Include the required members.** A platform client that lacks any of these is reported as Important:
   - `ShouldAutoResolveCredentials => false`
   - a `WithOptions` override that returns a new instance of the same class, built with the same credentials
   - `BackendAdaptationHandler` and `OpenTelemetrySource`, set in the public constructor and again in the private constructor that `WithOptions` calls

2. **Check the case of new hand-written public names, parameters and options.** In PascalCase and camelCase, an initialism is written like a word, as in `ApiKey` and `AwsClient`, unless it has two letters, as in `IPAddress`. Write `Id` and `Ids` even where generated code has `ID`. A product name that isn't an initialism keeps its capitals, as `GitLab` does. The rule skips a name that overrides or implements an existing one, or that is the same option on another client.

3. **List the public surface in the pull request description.** Any new public name, parameter or option missing from it is an Important finding.

4. **Compare the change with `CLAUDE.md`.** Reviewers report a violation of that file as Important and quote the rule that was broken.

5. **Expect no finding on accepted patterns.** `#pragma warning disable CS0809` around an `[Obsolete(..., true)]` override on a platform client is not reported. Neither is a null-forgiving `!` in `src/Anthropic.Tests`, or a target-framework `#if` with no `#else` that only adds an overload or passes an argument `netstandard2.0` lacks.